**`X-Api-Key` from the Anthropic C# SDK v13**

*My gateway can't read bearer tokens. How do I get the C# SDK v13 to send `X-Api-Key`, given that our machines also have credentials in environment variables?*

The `Anthropic` package 13.0.0 targets Claude API version `2026-10-21` and sends `ApiKey` as `Authorization: Bearer <key>`. Supply the old header through `ExtraHeaders` and null out both credential properties:

```csharp
AnthropicClient client = new(
    new ClientOptions
    {
        ApiKey = null,
        AuthToken = null,
        ExtraHeaders = new Dictionary<string, string> { ["X-Api-Key"] = apiKey },
    }
);
```

The two nulls handle your environment concern. They prevent a credential picked up from `ANTHROPIC_API_KEY` or `ANTHROPIC_AUTH_TOKEN` from being sent alongside your header.